**Writing the text a refused user will read**

A landscaping-software team is drafting the wording its staff see when a prompt or upload to Claude is refused. The developer wants a case-specific reason plus a fixed pointer to the helpdesk form, and asks in what order they appear.

With Inference hooks in a Claude Enterprise organization, the message for a denied request or file has three parts: the `deny_reason` that the AI security server returned for that request (when present), a blank line, and an appended text. Set the appended text under **Custom blocked prompt message**, up to 500 characters. The user might then see:

```
This prompt matched rule 12.

Request an exception through the helpdesk form.
```

If you leave the custom text unset, a built-in default directs the user to their administrators. Switching the appended message off leaves the `deny_reason` alone.